Advertisers who run PPC (pay-per-click) and paid social campaigns on several platforms can handle them from a single Claude chat. Creating, managing and reporting on campaigns across Google Ads, Meta Ads (Facebook, Instagram), TikTok Ads, LinkedIn Ads, Microsoft Ads (Bing) and Amazon Ads is the job of a plugin in the Claude marketplace on claude.com. That plugin is named Windsor.ai for Paid Media.